One chart every 200-300 words is the visual density required of the equity research report put together in Task 5 (Report Assembly), which places every chart that was made somewhere in the document. Meeting that density takes broad coverage, so the preceding step lists 25 charts as required and another 10 as optional. That preceding step is Task 4, Chart Generation, of the initiating-coverage skill in the anthropics/financial-services repository.